**Turning down every member who asked for one connector**

When several members of a Claude Enterprise organization are waiting on the same connector from the connector directory, an administrator can refuse all of them in one API call. The refusal applies to the Connector Request, the object that collects those members' requests for that connector. The call is `POST /v1/organizations/connector_requests/{directory_connector_id}/deny`, named Deny Connector Request, in the beta Connectors API of the Claude API. It requires `anthropic-beta: ce-connectors-2026-09-16` and is unavailable to Claude Platform (Claude Console) organizations and to those with HIPAA readiness enabled.